**The `thinking` field in the Python Claude Agent SDK**

`thinking` is a field of `ClaudeAgentOptions`, the options type of the Python Claude Agent SDK. It arrived in version 0.1.36 to give fine-grained control over extended thinking, which is Claude's internal reasoning process. That release also added the `ThinkingConfig` types: `ThinkingConfigAdaptive`, `ThinkingConfigEnabled` and `ThinkingConfigDisabled`. Version 0.1.36 deprecated the older `max_thinking_tokens` field and gave `thinking` precedence over it, so when both were set, `thinking` was the one that applied.